A security team returning to review its Claude setup may want to spot what is different: which controls were added recently, which ones had a value change recently, and how results have moved overall. On Claude Enterprise, markers flag the new and recently changed controls, and trends over time show the movement in results. Both appear in the security center, under "Security posture" in Organization settings.